Mei leads platform engineering at a game studio. She wants to check a bot identity in the Claude API from her laptop today, and later have an automated job run the same check. She knows she needs an admin-level token but not where it comes from.

The call she needs is the Claude API's Get Service Account endpoint, `GET /v1/organizations/service_accounts/{service_account_id}`, which fetches a service account, meaning a named non-human identity in her organization. It requires an OAuth access token with the `org:admin` scope, and there are two places to get one.

The first is this command:

```bash
ant auth login --scope org:admin
```

The second is a workload identity federation (WIF) rule. A token from either origin satisfies the requirement as long as it has the `org:admin` scope. An Admin API key is not a third option, since the endpoint does not accept those keys.